To tell which computer action the model requested, code handling Anthropic's most recent computer use tool shape reads `tool_use.name`, not an `action` field in the input. A screenshot request arrives under the member name `screenshot` and a click under `left_click`, with the input holding just that action's parameters. The block is marked as part of the computer toolset by one field:

```
toolset_name: "computer"
```

Calls take this form under `computer_toolset_20260801`, which the Anthropic Computer Use Demo supports.